**DirectBooker: A Hotel Plugin in the Claude Marketplace**

DirectBooker is a plugin that a user can add to Claude in order to find hotels and book them direct. It is listed in the Claude marketplace at claude.com/marketplace/plugins/directbooker, where its summary reads: "Find great hotels, then book direct. Search, availability, and reservations."

The listing describes the plugin's job with three verbs: discover, compare and book. A traveler heading to a destination can look for accommodation in the right neighborhood, with the right vibe and with the amenities they need. For every property, according to DirectBooker, the plugin shows photos, real-time rates and availability.

DirectBooker says its coverage takes in two kinds of hotel. The first is independent and boutique hotels. The second is hotels from all major hotel brands worldwide, and the listing names Best Western, Choice, Hilton, Hyatt, Marriott and Radisson before adding "and more."

Booking direct, in DirectBooker's usage, means that the reservation is made with the hotel itself, on the hotel's official website. The plugin helps the traveler find and compare properties, and the booking then takes place on that site. DirectBooker states two consequences of this arrangement. The traveler gets the direct rate, and the traveler keeps what they have already earned: points, elite status and benefits, and exclusive member offers.